**I'm writing test cases for a ticket router on `claude-haiku-5-5` and want some deliberately tricky ones. What should go in?**

Cover three scenarios in which a Claude ticket classifier might pick the wrong intent:

- **Implicit requests.** The customer expresses a need indirectly, for example by mentioning a long wait for a package without asking about the order.
- **Emotion over intent.** The customer is dissatisfied, and the classifier might prioritize the emotion over the underlying problem.
- **Multiple issues.** One interaction raises several problems, which can make the primary concern hard to identify.

Treat these three as a starting point, because the list is not exhaustive. Your situation might have edge cases of its own. For any you expect, consider adding explicit instructions or examples to the prompt that show how to handle them.